# Review comments on a team guide to Claude Code in VS Code

A teammate drafted an onboarding guide for the Claude Code VS Code extension. The review compares three draft sentences with what changed in Claude Code 2.1.336 (December 3, 2026). The team uses the extension's new look, the newer of its two interface designs.

> Keep a separate cheat sheet that explains what every slash command does.

**Comment:** The extension covers this already. Version 2.1.336 improved the Slash commands dialog in the new look so that each command said what it does. Tell readers that `/help` opens the dialog and that `/skills` puts skills at the top of the list.

> To see a finished edit in context, open the file yourself and compare.

**Comment:** Point to Open diff instead. The release made Open diff in the new look display a finished edit in the diff editor together with the whole file. Add one more detail: in chats opened from the session list, edits went back to opening in a diff tab, provided there is room beside the chat.

> VoiceOver users should expect Claude's last reply to be interrupted.

**Comment:** This describes behavior that 2.1.336 removed. The release improved screen reader support so that "Ready for your input." no longer cut off the last reply in VoiceOver. The new look also stopped announcing an agent's state two times.

**General:** State the version in the guide, and mention that `claude --version` shows the installed one.